**What `credential_host_restricted` means for a Bundle credential**

`credential_host_restricted`, when it answers a credential request in the Claude Tag API (beta; Claude Enterprise organizations only), has status `400` and points to a domain entry. The message calls that entry a network rule. It blocks requests to a host in the credential's `allowed_hosts` or to its `auth.token_endpoint`, or holds them for approval. The entry may live in any Bundle, including one attached somewhere else, and a block limited to certain methods or paths still counts.